**The inbound default for cross-session messages**

The inbound default is what Claude Code uses when no `crossSessionInbound` value applies to a session receiving messages from your other sessions. It decides message by message from the permission modes of sender and receiver, with exceptions such as messages refused in some Agent SDK apps. Sessions fall into two classes: those that bypass permission prompts, and all others. Plan mode counts as bypassing in interactive terminal sessions with bypass permissions available. Auto, `acceptEdits` and `dontAsk` count as prompting.